Before his agency's content team connects Claude to a client's website system, a technical lead wants an inventory of the operations that the connection exposes. The client uses Adobe Experience Manager (AEM), and the team has picked the Adobe Experience Manager plugin from the Claude marketplace. Its listing names five tools:

```
list-aem-environments
lookup-api-spec
read-api
write-api
delete-api
```

He copies the five names into his notes and marks that `write-api` and `delete-api` appear alongside `read-api`. The same listing describes what the plugin is for: creating, editing, searching and publishing pages and content fragments, searching for assets, and generating renditions of assets in AEM from a description of what the user needs. It also states that all changes respect the user's AEM permissions.